`--check-integrations` is an argument to the `/cold-start-interview` command of the legal-builder-hub plugin in Anthropic's anthropics/claude-for-legal repository. It re-runs only the integration-availability check from Part 0 of the interview and updates the `## Available integrations` table in the plugin's CLAUDE.md. The role and the practice profile stay as they were. It is intended for use after an MCP connector is added or removed.

```
/legal-builder-hub:cold-start-interview --check-integrations
```